Which error a `tool_reference` block causes in the Claude Messages API depends on the kind of `tool_result` that holds it. `cannot be mixed with other content` is the 400 error when text, an image or a document sits beside the blocks. For a running result (`status: "running"`) or a late result (one that follows an earlier result of the same call), the error is ``a `tool_result` that holds a `tool_reference` block`` instead. Both are avoided by letting the tool finish and then sending one final result that has only `tool_reference` blocks.